**Few-shot prompting with images in the Claude Messages API**

Few-shot prompting means showing the model solved examples before the real question. With images, the Claude Cookbook notebook "Best practices for using vision with Claude" (published May 8, 2024) builds these examples from alternating turns in the `messages` list. Every example is a `user` turn with an image block and a question, then an `assistant` turn with a text block giving the correct answer. The last `user` turn carries the real image and repeats the question. The technique does not always work with images. This Python SDK version uses `claude-opus-5-5`:

```python
import base64
from anthropic import Anthropic

client = Anthropic()
MODEL_NAME = "claude-opus-5-5"

def speed_question(path):
    with open(path, "rb") as f:
        data = base64.b64encode(f.read()).decode("utf-8")
    return {
        "role": "user",
        "content": [
            {"type": "image", "source": {"type": "base64", "media_type": "image/png", "data": data}},
            {"type": "text", "text": "What speed am I going?"},
        ],
    }

message_list = [
    speed_question("70.png"),
    {"role": "assistant", "content": [{"type": "text", "text": "You are going 70 miles per hour."}]},
    speed_question("100.png"),
    {"role": "assistant", "content": [{"type": "text", "text": "You are going 100 miles per hour."}]},
    speed_question("140.png"),
]
response = client.messages.create(model=MODEL_NAME, max_tokens=2048, messages=message_list)
```